Version `2026-10-21` of the Anthropic API omits certain old fields from organization-management responses and reports no error about it. The affected areas are RBAC (role-based access control) groups, RBAC group members, RBAC roles, organization and workspace rate limits, API keys, and Claude Enterprise Analytics. Each dropped field has a replacement, such as `scope` in place of an API key's `workspace_id`. Newer SDK and `ant` CLI releases send this version by default, so code built on them has to read the new names.